**Q: Some threads show `terminated` while their workflow run is still going. Is that a bug? I expected them to live until the run ends.**

**A:** That's expected. In Claude Managed Agents (beta), `terminated` is the status of an archived thread. The server archives each thread of a dynamic workflow run no later than the end of the run, and it can do so earlier: as soon as the thread returns its result or the run finishes with it.

Plan for archiving to catch a thread mid-activity. If a thread is still running or waiting on your client when the server archives it, whether at the run's end or before, the server stops it first. Any call from that thread that was still waiting on your client is then void.